Out of forty flagged messages that a resume-editing tool's script requested overnight, thirty-seven arrived and three returned 404. The script wrote those three to a "gone forever" list that it never revisits.

That list is premature. When only some message reads (requests to read a flagged message) on the Safety Cases API return a 404 error, the error can be temporary. The order of work is to check each failing request against the limits on message reads first, and then to try again later. The developer changes the script so that a 404 schedules a later attempt.

If a message still can't be read after that, it has to be investigated another way. That means looking for its Transcript in the workspace's Case bucket, when the workspace has one, or using the team's own logs when there is no Transcript.